What does the central request look like for an agent that sometimes delegates and sometimes works alone? A developer of a 3D-printing script assistant expected a special flag. The orchestration mode in Anthropic's example is no API parameter, and its main loop in the Python SDK makes one streaming call, whatever the mode.

```python
with client.messages.stream(
    model=self.model,               # "claude-opus-5-6"
    max_tokens=64000,
    system=SYSTEM_PROMPT,           # static for the whole session
    output_config={"effort": EFFORT},  # "xhigh"
    tools=[WORKFLOW_TOOL, BASH_TOOL],
    messages=self.messages,
    timeout=REQUEST_TIMEOUT_SECONDS,   # 600
) as stream:
    response = stream.get_final_message()
```

`WORKFLOW_TOOL` fans subtasks out to parallel subagents, and `BASH_TOOL` runs shell commands locally without a sandbox. Setting effort at the top level of the request needs no beta header. The `system` prompt never changes, which keeps the cached prefix intact. Mode switches arrive as mid-conversation system messages inside `messages`, on models and platforms that support them.